**Do options passed in code replace what the settings files say?**

Q: If I give `allowed_tools` or `settings` to `ClaudeAgentOptions`, do the permission rules in my `.claude` files get thrown away?

A: They are kept. In the Python Agent SDK (`claude-agent-sdk`), permission rules supplied through `allowed_tools` or `settings` are added to the rules found in the loaded settings files: user (`~/.claude/settings.json`), project (`.claude/settings.json`) and local (`.claude/settings.local.json`). Passing `allowed_tools=["Read", "Grep", "Glob"]` therefore extends the files' rules.

Single values work differently. For most of them, Claude Code uses the value in `settings` in preference to the one in those files.

Managed policy settings are a further layer to account for, because they take precedence over most programmatic options.